**Comparing preview helpers before picking a language**

*We could build our Claude Managed Agents front-end service in Ruby or in TypeScript. Do the SDK helpers for live text previews do the same amount of work?*

They share one job and differ on another. For Claude Managed Agents (beta) event deltas, each SDK's accumulator helper handles the bookkeeping for `index`, the position of the content block that a delta extends (spelled `Index` in C# and Go).

Only four helpers go further and key the accumulating preview by the event's `id` (`ID` in C# and Go): Go, Java, Ruby and C#. The Python, TypeScript and PHP helpers do not. In Ruby, then, the helper tracks both block and event. In TypeScript, it tracks the block, and your code keeps the map from event `id` to preview.